A 100-character label for a custom Agent Skill fits in the current Claude Skills API, where the limit is 255 characters and labels need not be unique. It would exceed the 64-character cap that applies under the `skills-2025-10-02` beta header, where `display_title` also has to be unique in the workspace. Leave the label out of a request that has no beta header, and it is derived from the `SKILL.md` `name`. The field with these looser rules is `display_name`.